Claude projects, in their redesigned beta form on Team and Enterprise plans, run on the web and in the Claude desktop and mobile apps. Because of that, a member can steer any thread, one of the parallel pieces of work in a project, from either a computer or a phone. A new project can be opened from both the Chat tab and the Code tab, and it isn't shared with other members.